**Weird thing happened. I asked Claude for trails through a connected app and the results were all dog-friendly. I do have a dog, but I never mentioned her in that chat. How did it know?**

The likely explanation is memory, through which Claude draws on context you shared in earlier conversations. When Claude suggests a connected app (an outside service you've linked to Claude, such as AllTrails), it uses that earlier context to make the suggestion more relevant to you. If you told Claude in a previous chat that you have a dog, a trail search can filter for dog-friendly options by default, with no need for you to repeat it. Claude is the one using that context; the connected app itself can't see your other conversations.